An engineering manager, Felipe, collects Claude Code usage metrics for his whole department. The dashboard shows totals, but he wants to see how much each team uses, and he has been matching numbers to a staff spreadsheet once a month.

Labels on the metrics can do that grouping. Claude Code 2.1.161 (June 2, 2026) began including the values of `OTEL_RESOURCE_ATTRIBUTES` as labels on metric datapoints. OTEL refers to OpenTelemetry. With those labels in place, usage metrics can be sliced by custom dimensions like team or repo.

Felipe asks each group to put its team name, and the repository if useful, into `OTEL_RESOURCE_ATTRIBUTES` where Claude Code runs. On version 2.1.161 or later those values travel with the datapoints, and he groups the dashboard by the team label.